Four half-finished export scripts clutter the repository of a tutoring center's back-office app: one for parent-night slides, one for attendance charts, one for welcome letters, and one for printable term reports. Anthropic's pre-built Agent Skills, ready-made capability packages for Claude, cover all four and are available for immediate use:

- PowerPoint (`pptx`) creates presentations, edits slides, and analyzes presentation content.
- Excel (`xlsx`) creates spreadsheets, analyzes data, and generates reports with charts.
- Word (`docx`) creates documents, edits content, and formats text.
- PDF (`pdf`) generates formatted PDF documents and reports.

In the Messages API, the developer lists each Skill's `type` and `skill_id` in `container.skills` and includes the code execution tool, because Skills run in its container. These four are offered on claude.ai, the Claude API, and some cloud platforms, but not in Claude Code.